**I assumed the last day of a five-day close is just staff accountants locking the period. Is that how Anthropic's finance plugin sees it?**

No, the final day is broader and has different owners. In the typical 5-day close calendar of the close-management skill in Anthropic's finance plugin, the last day is T+5, counting T+1 as the first business day after month-end. The controller, FP&A and finance leadership are responsible for it, while staff accountants are named for T+1. Period lock is one of six activities on T+5. The others are final adjustments, the hard close that finalizes the financial statements, distribution of the reporting package, the forecast update and the close retrospective.